On his first week as an account lead at an advertising agency, Tomás inherits a ClickUp workspace built by someone who has since left. He does not know how it is organized or where a particular client's work sits, and he would like Claude to help him get oriented.

Three tools in the ClickUp connector for Claude, listed in the Claude marketplace, serve for searching and viewing a workspace:

- `clickup_search`
- `clickup_get_workspace_hierarchy`
- `clickup_get_workspace_tasks`

Each one matches a part of his problem. The tool `clickup_get_workspace_hierarchy` retrieves how the workspace is structured, `clickup_search` is the search tool for finding something such as a client's name, and `clickup_get_workspace_tasks` retrieves tasks from the workspace. Tomás gets these by choosing "Add to Claude" on the ClickUp listing.